**Q: We retarget pull requests and force-push base branches a lot. What habits keep the required Claude Security check honest?**

The Claude Security plugin's CI guide warns that a required status check can turn green on a commit whose scan failed, and several of its rules concern base branches. Once a pull request's base branch has changed, do not re-run an older run. If the base branch was force-pushed, or the base was changed with `GITHUB_TOKEN`, push a commit. The guide adds a rule about external branches, meaning pull request branches in another repository such as a fork: do not skip the job for them, because a skipped job counts as passing.